Claude Opus 5 limits on Claude Platform are as follows. The context window is 1M tokens, which is both the default and the maximum. Output tops out at 128K tokens. The prompt-cache minimum is 512 tokens, down from 1024 on Claude Opus 4.8. Fast mode exists for this model on the Claude API only. Rate limits are counted in a bucket of its own, separate from the combined pool that the Opus 4.x models share.